A bootcamp student using Claude Code on the Anthropic API asks for quicker replies before a live demo. Afterwards he has two questions: did it work, and why is his model now Claude Opus 5.5 when he had picked a different one?

Both answers come from how fast mode is enabled. Fast mode is a high-speed configuration for supported models with a higher cost per token. When he turns it on with `/fast`, Claude Code shows the confirmation message "Fast mode ON", and a small `↯` icon appears next to the prompt for as long as fast mode is active. Those two signs tell him it worked.

The model change is expected too. On the Anthropic API, Claude Code switches a user from most models without fast mode to Opus 5.5 by default when fast mode is enabled with `/fast`.